An appliance maker's support bot resends one thick dishwasher manual with every customer question. The developer wants to stop paying as if the manual were new each time, and also wants a way to investigate if the savings don't show up.

Two companion Claude API features cover the two halves. Prompt caching handles the reuse and is controlled with `cache_control`. Its usage, pricing benefits and implementation examples are at `https://platform.claude.com/docs/en/build-with-claude/prompt-caching.md`.

Cache diagnostics handles the investigation: it finds out why a request missed the prompt cache. That spares the developer from comparing logged requests by eye when a question about the manual doesn't hit the cache. How to use it, and any beta header it needs, is at `https://platform.claude.com/docs/en/build-with-claude/cache-diagnostics.md`. The order of work is to add `cache_control` first, then turn to diagnostics when a particular request misses.